**Q: If the Early Reachability Audit checks every message against every state, how does it keep from padding the numbers with guesses?**

Breadth and proof are separate requirements in this stage of the Claude Security plugin's attack-surface-analysis skill. The audit tells Claude to compare every message type against every state across every configuration, but every claim still needs a recorded trace. For an item in the inventory of early-reachable code paths, that means a trace starting from a named entry point. An item whose trace hasn't been established is unproven. Unproven items are excluded from all counts and listed separately, so they remain visible to the user without affecting the reported totals.